**Can I find out how many tokens a prompt uses for Claude on Bedrock? I went looking in the Anthropic SDK first.**

Look in an AWS SDK instead. On Amazon Bedrock's `bedrock-runtime` endpoint, token counting for Claude runs through Bedrock's own `CountTokens` API, and you call it with an AWS SDK. Coverage is limited as well: only select Claude models support token counting on this endpoint, so confirm that yours is one of them before building on it. AWS describes the `CountTokens` API at https://docs.aws.amazon.com/bedrock/latest/userguide/count-tokens.html.